The supplier bid, one of two records in the claude-for-manufacturing plugin's supplier-bid contract, is written once per supplier response, at the time the bid is ingested. Its fields mirror the mandated response format that the quote package asked suppliers to use, a format defined in `reference/bid-comparability.md` of the `supplier-quote-request` skill. A conforming bid therefore fills every field, while an off-format bid shows exactly where it fell short.